A bakery owner with two shops asks for monthly sales numbers and dreads getting a wall of rows to decode before opening time. She wants to know whether something needs fixing.

The report-builder skill in Anthropic's Small Business plugin (in the anthropics/knowledge-work-plugins repository) is written for that wish. It tells Claude to deliver two artifacts every time, in a fixed order. The chat summary comes first, following the structure in `reference/output_template.md`, and it opens with what changed and what that means instead of a table. The XLSX workbook comes second.

The skill's reasoning is that an owner asks for a report because they want a decision, not a spreadsheet. Its own phrasing is: "The summary is the product; the workbook is the appendix." The baker reads the meaning first and opens the workbook for detail.